**Swapped keys on the Claude Tag API and went from 401 to 403 with a code. Progress?**

The two statuses point to different problems. A `401` means the `x-api-key` header is missing or the API doesn't recognize the key, and the fix is to send an Enterprise Admin API key in that header.

A `403` with `error.details.error_code` is an access error, caused by the kind of key, its scopes, or a change your organization can't make. Look up the code. For example, `api_key_scope_missing` means the key lacks `read:claude_tag` for a read or `write:claude_tag` for a change, and `organization_level_scoped_api_key_required` means you should ask your primary owner for an organization-level Enterprise Admin API key. The API is in beta for Claude Enterprise organizations only.